In the Claude Messages API, streaming refusals are always on. Safety classifiers check each response while it streams and can stop it for a possible policy violation, so any stream can finish with `stop_reason` `"refusal"`. This Python request is subject to that check like any other:

```python
client = anthropic.Anthropic()

with client.messages.stream(
    model="claude-opus-5-6",
    max_tokens=1024,
    messages=[{"role": "user", "content": "How do I prevent buffer overflows in C?"}],
) as stream:
    response = stream.get_final_message()

refused = response.stop_reason == "refusal"
```

The stream closes in the normal way with no error event, and the stop reason comes only at the end.